# Two engineers discuss Claude Fable 5.1 and a 16,384-token limit

**Priya:** I want to limit each turn of our Claude Fable 5.1 coding agent to 16,384 output tokens. Anthropic ran Fable 5.1 at its default effort on SWE-bench Pro on August 26, 2026, and it solved 94 of 100 problems with that cap and 94 with a 64,000-token cap.

**Tomas:** That was a single run per cap. The 100 problems were a stratified subset of a 482-problem set, and the scores can't be compared with that set's. Did you see the other benchmark, Anthropic's internal set of about 130 repository tasks?

**Priya:** Only the prices. A Fable 5.1 attempt cost $8 USD at 16,384 and $13 USD at 64,000, billed as a customer would be with a 5-minute prompt cache. Claude Opus 5.5 went from $3 to $4 USD and Claude Fable 5.2 from $6 to $19 USD, both at list prices.

**Tomas:** Now count what the cheaper setting broke. In that plain API agent loop, with one attempt per task, the 16,384 cap ended 117 Fable 5.1 attempts, and just 9 of them passed. Opus 5.5 had 66 ended and 1 pass. Fable 5.2 had 226 ended and 20 passes. For those two models, a turn reaching the cap ended the attempt.

**Priya:** Yet long turns are scarce. With the cap at 128,000, only 0.46% of Fable 5.1's turns passed 16,384 tokens.

**Tomas:** Right, and 2 of its 14,331 turns went beyond 64,000, with one turn reaching 128,000. Per-turn rarity and per-attempt damage are separate measurements. The two benchmarks disagree, so we should test both caps on our own tasks.